**When "go ahead" should not be enough**

At an online furniture store, support staff work with an agent running on Claude Opus 5.6. The team has tuned its system prompt so that it proceeds when a user says to. Large refunds are the exception: a manager must sign off, even if the staff member insists.

An action like this, which needs approval despite the user's go-ahead, should be written into the system prompt as an explicit rule. For example, the developer could state that large refunds always require a manager's approval, whoever asks for them.

A prompt is no guarantee, however. If the rule must hold every time, the developer should also enforce it in the application itself. Here, that could mean the store's refund code rejects any large refund that lacks a recorded manager approval, whatever Claude Opus 5.6 requests.